**Q: I've annotated the methods in my `WeatherService` with Spring AI's `@Tool`. What goes in the main class so the Java MCP server can offer them?**

Declare a `ToolCallbackProvider` bean in your `@SpringBootApplication` class. The Spring AI weather server for the Model Context Protocol (MCP) does it in `McpServerApplication`:

```java
@SpringBootApplication
public class McpServerApplication {

	public static void main(String[] args) {
		SpringApplication.run(McpServerApplication.class, args);
	}

	@Bean
	public ToolCallbackProvider weatherTools(WeatherService weatherService) {
		return MethodToolCallbackProvider.builder().toolObjects(weatherService).build();
	}
}
```

`MethodToolCallbackProvider` takes the service object passed to `toolObjects(...)` and turns its `@Tool` methods into callbacks that the MCP server can run. In MCP, tools are functions that the LLM can call with user approval.

This server speaks MCP protocol version 2025-11-25, the version that the latest stable Java SDK release supports. A client that supports only 2026-07-28 cannot connect to it.